Kwame, who looks after a school district's IT help desk agent, restarts it by hand after every few requests so the conversation stays small. He guesses the timing and sometimes forgets.

SDK-based automatic context compaction takes over that decision. It is enabled with the `compaction_control` parameter of the Anthropic Python SDK (0.74.1 or later). The SDK monitors token usage on each turn, and when usage exceeds a configurable threshold, it has Claude summarize progress and continues from that summary. In the support-ticket workflow of the Claude Cookbook tutorial dated November 24, 2025, the context reset on its own once handling several tickets had produced 5k+ tokens of tool results. The trigger was accumulated tokens, so nobody had to count tickets.

This SDK method is useful with older models or a cheaper summarization model. Opus 4.6 users are pointed to server-side compaction.